A developer experience manager at a media company learns that engineers have been installing add-ons for their coding agent on their own, because no one told them which ones were allowed. He wants to end the unsanctioned installs without banning new tools. The add-ons are MCP servers, which connect Claude Code to external data sources and tools through the Model Context Protocol. Anthropic's guide "Scaling agentic coding across your organization" recommends a curated integration marketplace, an internal "app store" of pre-approved MCP servers. For each tool, the store includes security assessments, approved use cases, and implementation guidelines. According to the guide, this prevents shadow IT adoption while enabling innovation, which covers both of the manager's goals. His work is to assemble the pre-approved list and attach those three items to every entry.